**SEP-834: Full JSON Schema 2020-12 Support**

SEP-834, titled Full JSON Schema 2020-12 Support, is the Model Context Protocol (MCP) proposal that addresses comprehensive support for JSON Schema 2020-12 features. It is separate from SEP-1613 (created 2025-10-06), which lists it as related work. SEP-1613 lays the foundation by establishing 2020-12 as the default dialect for schemas embedded in MCP messages, and leaves comprehensive feature support to SEP-834.